# Worked example: finding one reader's requests in a Python recipe app

A recipe app calls Claude through the Anthropic Python SDK, and its developers want to look up a single reader's requests among the Claude API's OpenTelemetry spans. The tool for this is baggage: key-value pairs in a request's W3C `baggage` header. A `user.id` entry sets the `user.id` attribute on that request's API spans.

**Step 1: choose the ID.** The app has an internal ID, `r_8031`, and an email address for each reader. The opaque ID is the right one, because the API drops any `user.id` that contains an email address.

**Step 2: attach it around the call.**

```python
from anthropic import Anthropic
from opentelemetry import baggage, context

client = Anthropic()

token = context.attach(baggage.set_baggage("user.id", "r_8031"))
try:
    message = client.messages.create(
        model="claude-opus-5-6",
        max_tokens=1024,
        messages=[{"role": "user", "content": "Suggest a lentil soup"}],
    )
finally:
    context.detach(token)
```

`context.attach` returns a token, and `context.detach(token)` in `finally` runs even if the request fails.

**Step 3: confirm that the headers go out.** The SDK uses the application's propagator on each request to send trace context in headers such as `traceparent`. Baggage goes along only when that propagator also writes it. An application that registered only the W3C trace context propagator sends trace context without baggage, so this app needs the W3C baggage propagator too. A request with no `traceparent` header means that the W3C trace context propagator should be registered.

**One exception.** The API doesn't set `user.id` at all if an organization has a HIPAA or FERPA data-handling restriction with Anthropic.